Kenji writes software for a chess club that plays over video. When someone moves a piece, his app has to pass the move as its own data to the other participants, and now and then to just one of them. The Windows Zoom Video SDK has a command channel for sending custom data. The Zoom plugin's video-sdk skill, published in Anthropic's knowledge-work-plugins repository, presents it as the `IZoomVideoSDKCmdChannel` singleton, one instance obtained from `sdk->getCmdChannel()`.

```cpp
IZoomVideoSDKCmdChannel* cmdChannel = sdk->getCmdChannel();

cmdChannel->sendCommandToAll(L"custom-data");
cmdChannel->sendCommand(user, L"private-data");

void onCommandReceived(IZoomVideoSDKUser* sender, const zchar_t* cmd) override { }
```

He calls `sendCommandToAll` to reach everyone and `sendCommand` to reach a single user. Incoming commands land in `onCommandReceived`, a callback on his delegate class that implements `IZoomVideoSDKDelegate`, which hands him both the sender and the command.